**What has to be in place before we can use the Claude Code Analytics API?**

*Checklist please: price, prerequisites, who sets it up. We're a Claude Console org.*

On price, the Claude Code Analytics API, which reports daily Claude Code productivity metrics for each user, is free for Claude Console organizations on the Claude API.

There are two prerequisites. Your organization needs access to the Admin API, because the Claude Code Analytics API is part of it. You also need a Console Admin API key to authenticate the requests.

Creating that key is a job for an organization admin, so if you don't hold that role, ask someone who does. The admin creates it on the Admin keys page in the Claude Console, at https://platform.claude.com/keys/admin-keys.